Readers of a Common Room attribution result see its limits in a coverage note. Claude states there which path and slice were used, what was excluded, how many successful actions were counted, and any $0 amounts, bulk-created opportunities or test records. Domain caveats cover subsidiaries, job changers, unmatched rows and companies with multiple domains. Ahead of the note come the `Definition: …` line, a headline, and a table listing each opportunity's domain, created date, stage, amount, label, first touch (rep, action and date) and days elapsed from that touch. The roi-attribution skill in the Common Room plugin prescribes this format.